**Q: Just checking my understanding: in Anthropic's tiered social studies lessons, the lowest group still works on the same big question as everyone else?**

Correct. Rule R2 of the `k12-lesson-differentiation` skill's social studies reference says engagement must be preserved at the Below tier, the version for students below proficiency level. All three tiers (Below, At and Above) engage the same essential question and the same source context, "with different supports, not different tasks." The rule specifically tells Claude not to hand rich primary sources or compelling essential questions to At and Above students while giving worksheet drills to Below students. What varies between tiers is the support students receive.